# Worked example: one Git checkout, several usage Projects in Claude Code

Priya's Enterprise organization groups Claude Code usage by claude.ai Project. Her Git checkout has `attributionProject` set to Project A in the root `.claude/settings.json` and to Project B in `services/api/.claude/settings.json`. She has trusted the repository's folder, runs v2.1.347 locally, and no other file sets the key.

Outside cloud sessions, Claude Code sends the first valid value from: the server-assigned Project for a Remote Control session running a Project's thread, `CLAUDE_CODE_ATTRIBUTION_PROJECT`, a `/project` choice (unless managed settings set `attributionProject`), the highest-precedence settings file with the key, and the `attributionProjectPolicy` default.

**Starting in `services/api`.** Project B is sent, because from v2.1.339 a starting subfolder's Project wins over one in the checkout's root.

**Starting in `services/web`, which sets nothing.** Claude Code can look upward through `.claude/settings.json` files as far as the root and find Project A, which it doesn't do for other keys. On Linux and macOS, it would skip the files above the subfolder if another operating system account owned the repository.

**Running `/project` with Project C's ID.** The command outranks both files, so C applies until Claude Code restarts. If she moves the session to the background, it keeps C across restarts. Before v2.1.347, that move made the Project stop applying.

**Running `/project <id> --save` in the terminal.** Later sessions started in that folder keep C, and the confirmation tells her which other folders of the repository use it. `/project clear` stops using it, and `/project clear --save` in the same folder removes the saved choice.